**Q: Talking-avatar ad with a spoken script in QuickDesign. I assume Kling 3 Pro is the wrong model?**

Correct. The QuickDesign skill for `@quickdesign/cli` says not to use Kling 3 Pro for spoken-script UGC (user-generated-content style video), and it gives two reasons. Kling's text-to-speech is weaker than Seedance's native voice, and Kling 3 Pro has no `--reference-audio` continuity to keep a voice consistent. The skill's instruction is direct: "For talking-avatar work always start at Seedance R2V." R2V stands for reference-to-video, and the skill points to its Seedance 2.0 R2V page, `seedance-2.0-r2v.md`, for talking-script UGC. Kling 3 Pro is kept for budget work such as simple loops, b-roll and clips without a spoken script.